Evidence for the mechanism gate has to match the claim made for the change. In an eval-driven cost-reduction search on a Claude-powered app, this adoption gate asks that the predicted cause of a saving be visible in the measurements. For a prompt edit proposed with the claim "this edit removes duplicate lookups", the matching evidence is fewer tool calls. A lower bill that arrives without the drop in tool calls does not satisfy the gate.